**Can a Zoom Rivet app use OAuth and still be API-only?**

It can, but not by switching the receiver off. The "Rivet Common Issues" guide in the Zoom plugin's `rivet-sdk` skill, in Anthropic's knowledge-work-plugins repository, notes that `disableReceiver: true` disables OAuth flow behavior. For the combination of OAuth and API-only behavior, it gives a two-part instruction: use a receiver-compatible configuration, and relax webhook verification as documented. The words "as documented" are part of the advice, so follow the documented method for relaxing verification. This guidance appears in the guide's entry on API-only mode confusion.